**`unknown_tag_key` and `invalid_tag_value`: name error, value error**

These two `400` codes in the Claude Admin API's project tags beta cover the two halves of an entry in `tags`. `unknown_tag_key` means that a name in `tags` isn't one of the organization's tag keys. List the tag keys and match `key` exactly. `invalid_tag_value` means that a value breaks one of the rules for values, so send one that follows them.